**Streamed text shows up in lumps instead of as it arrives**

*I'm looping over events from the Claude API in Rust and using `print!`, but the terminal doesn't update smoothly. What should the body of the loop look like?*

Flush stdout after each piece of text. With the Claude API Rust SDK, pull the text out with `event.text_delta()`, print it, and flush:

```rust
use std::io::Write;

while let Some(event) = stream.try_next().await? {
    if let Some(text) = event.text_delta() {
        print!("{text}");
        std::io::stdout().flush()?;
    }
}
```

The `use std::io::Write;` import is needed for `flush()`. The `if let Some(text)` check prints only when an event carries text. Here `stream` comes from `client.messages().create_stream(params).accumulate().await?`.